A translation agency's lead agent should be able to spread a big job over copies of itself. The developer plans to create a twin with an identical configuration, `multiagent` block included, and list the twin as a helper.

Claude Managed Agents (beta) doesn't allow that. An agent with `multiagent` set can't appear as another agent's subagent, and it can't appear in another agent's `workflows.predefined_agents`, the list of agents that background workflow runs may use.

An agent can list itself instead, in either list, using `{"type": "self"}`:

```json
{
  "multiagent": {
    "type": "multiagent_20261001",
    "subagents": {
      "type": "enabled",
      "predefined_agents": [{ "type": "self" }]
    },
    "workflows": {
      "type": "enabled",
      "predefined_agents": [{ "type": "self" }]
    }
  }
}
```

When the agent is read back, each `self` entry shows up as the agent's own `id` and `version`. The `multiagent_20261001` type is not offered on Amazon Bedrock.